Tomasz, a property analyst, reads logs from an agent that pages through long rental listings using the Claude Messages API browser toolset. Some entries show a number like 8, others show no number at all, and he wonders whether it means pixels, screens or something else.

The field is `scroll_amount` on the `scroll` action, and it counts scroll-wheel notches. It is optional. The smallest allowed value is 1, the largest is 10, and when it is left out the default of 3 notches applies. So the entries without a number scrolled three notches, and a single call cannot ask for more than ten.

This input moves eight notches down, at a coordinate target measured in viewport pixels:

```json
{
  "scroll_direction": "down",
  "target": {"type": "coordinate", "x": 500, "y": 400},
  "scroll_amount": 8
}
```